**Q: My prompt works with thinking on `claude-opus-5-6`, but a different recent Claude model never returns a `thinking` block. What am I missing?**

Possibly the default. `claude-opus-5-6` has thinking on by default, so requests to it need no extra setting. Some Claude 4.6 or later models have thinking off by default. To use thinking on one of those, include this in the Messages API request:

```json
"thinking": {"type": "adaptive"}
```

Once thinking is in use, remember that thinking tokens count toward `max_tokens` and are billed as output, so leave room in that limit. Also note that `claude-opus-5-6` might skip thinking on a very simple question and return just the `text` block.